Windsor.ai for Organic Traffic is a plugin listed in the Claude marketplace. Its listing describes it as a way to report on organic search and website traffic from Claude, with the data coming through Windsor.ai. To install it, a user clicks the "Add to Claude" button on the listing page. The plugin bundles a connector, six skills, five slash commands and one agent.